Telling an employee "You're careless." passes judgment on their personality. Saying "Your documentation has been incomplete" points instead at something they did, and this second form is the one to use in review feedback. The contrast comes from the tip "Focus on behaviors, not personality," one of the tips in the `performance-review` skill of Anthropic's human-resources plugin.